Marcus, a content writer at a software firm, owes his editor a 1200-word article and is staring at an empty page. He knows the audience and the points to make but has no structure yet.

The `/draft-content` command in Anthropic's Marketing plugin drafts blog posts, social media, email newsletters, landing pages, press releases and case studies. The plugin's README shows a blog post request with six inputs:

```
> /draft-content
Type: blog post
Topic: How AI is transforming B2B marketing
Audience: Marketing directors at mid-market SaaS companies
Key messages: AI saves time on repetitive tasks, improves personalization, requires human oversight
Tone: Authoritative but approachable
Length: 1200 words
```

Marcus replaces those values with his own. According to the README, the resulting draft has an engaging headline, an introduction with a hook, organized sections, SEO-optimized subheadings and a clear call to action.